**I swapped my auth library's token call for my own code so I could send a client assertion. Does the library still validate everything else for Sign in with Claude?**

Don't assume it does. Sign in with Claude (a Beta Service) has your back end run five steps, and two of them are security checks. Step 2 checks the `state` and `iss` values on the callback from `auth.claude.com`. Step 4 validates the ID token returned when you exchange the code. Once you replace a library's token request with your own, the library might skip both steps, including verifying the ID token's signature. Find out what your library does on that custom path. If it skips the checks, write them yourself: check `state` and `iss` before exchanging the code, then validate the ID token, signature included, before creating or linking an account.